**Q: So house style and playbook positions go in the shared claude-for-legal company profile too?**

They don't. According to the corporate-legal plugin's cold-start-interview skill in Anthropic's claude-for-legal repository, plugin-specific questions stay per plugin, and its examples are playbook positions, review framework, house style and supervision model. The shared profile, `~/.claude/plugins/config/claude-for-legal/company-profile.md`, holds the company questions: practice setting, company name, industry, what the company sells, size, jurisdictions, regulators, risk appetite and escalation names. The skill says that those company questions should not be re-asked if the profile exists, so Claude goes straight to the plugin-specific ones once you confirm the profile.